Two years into the job, a junior advisor looks back over her calendar and notices that the hours spent getting ready for meetings and tidying up afterward outnumber the hours spent with clients. She wonders whether she is unusually slow.

Anthropic's page for the webinar "Inside Claude for Financial Advisors" claims that her pattern is common: it says most advisors spend more of their week preparing for client meetings and following up on them than sitting with clients. The page explains why the time adds up. One client review can mean pulling from the CRM, the custodian, portfolio reporting, the financial plan and the last meeting's notes, and then logging every follow-up by hand. That claim is Anthropic's, and it is the problem the company presents Claude for Financial Advisors as addressing, through ready-made workflows for meeting prep, follow-ups, CRM updates and compliance checks.